Priya, a developer advocate at a small startup, wants to see the reusable add-ons that Anthropic's own developer relations staff use day to day with Claude Code, including ones that never appeared in the official marketplace. She also needs to know whether she can rely on them in a workshop next month.

The place to look is the `skills/` directory of the GitHub repository anthropics/claude-code-playground. It holds reusable skills that the Anthropic DevRel team uses itself and that are not part of the official plugin marketplace.

On reliability, the repository is direct: it is not an official Anthropic product. Entries are provided as-is, with no support and no guarantee they still work, and examples may break as Claude Code, the Claude API and the models change. Priya should therefore test any skill herself before showing it to attendees.